Transcripts and case-by-case results from a `/claude-api hillclimb` run on a Claude-powered app are not copied into the brief write-up delivered at the end. That write-up refers readers to `report.html` for such detail and stays short itself. Its location depends on the user's wishes: the PR description when a PR is wanted, or a markdown file when it is not. This is the run's text report, produced alongside `report.html` as its companion.